An Azure Kubernetes Service (AKS) workload may receive a Microsoft Entra `client_credentials` token that lasts more than 7,500 seconds, because Continuous Access Evaluation (CAE) or a token-lifetime policy in the tenant lengthened it. You can spot this by subtracting `iat` from `exp` in the decoded token. Such a token is refused in the Claude API's Workload Identity Federation exchange while the issuer keeps its limit of `7500`. The fix is to edit the federation issuer in the Claude Console and increase `max_jwt_lifetime_seconds` to match.